**The `include_archived` query parameter of List Tunnels**

`include_archived` is an optional boolean query parameter on `GET /v1/organizations/tunnels`, the Anthropic Admin API endpoint for listing an organization's MCP tunnels. Its default is `false`, so archived tunnels are excluded. Setting it to true adds them to the results.

```bash
curl "https://api.anthropic.com/v1/organizations/tunnels?include_archived=true" \
    -H 'anthropic-version: 2026-10-21' \
    -H 'anthropic-beta: mcp-tunnels-2026-05-19' \
    -H "Authorization: Bearer $ANTHROPIC_API_KEY"
```

This endpoint is deprecated and will be removed after a migration window. `/v1/tunnels` on the Claude API supersedes it.